The analytics dashboard example from Anthropic contrasts two prompts for current Claude models, including Claude 4.6 and later models and Claude Haiku 4.5. The less effective one is:

```text
Create an analytics dashboard
```

The more effective one states how ambitious the result should be:

```text
Create an analytics dashboard. Include as many relevant features and interactions as possible. Go beyond the basics to create a fully-featured implementation.
```

The second version requests the extra work explicitly instead of leaving Claude to infer it.